A private Kubernetes address such as `https://kubernetes.default.svc.cluster.local` can be registered with Claude Workload Identity Federation (WIF) even though Anthropic cannot reach it. There is a mode in which Anthropic never contacts the address and just compares the token's `iss` claim with the issuer's `issuer_url`. That mode is `inline` JWKS, where the cluster's keys are pasted into the federation issuer. When the public internet can reach the issuer, the setting to use is `"jwks": {"type": "discovery"}`.